An IT help-desk agent handles troubleshooting sessions that run for hours. It shows replies incrementally through a flag on a parsing call, keeps long histories manageable with a client option, and branches on whether a returned object is a stream. All three spots break when the team adopts the `anthropic` Python SDK 1.x.

Each has a defined successor:

- **Streaming.** `messages.stream()` takes the place of `parse(stream=)`.
- **Long conversations.** Server-side compaction takes the place of the `compaction_control` option.
- **Type checks.** `isinstance` checks against `Stream` break and have to be retargeted.

One search lists the candidates:

```bash
grep -rnE "parse\(.*stream=|compaction_control|isinstance\(.*Stream" .
```

After editing, the team re-runs the search, accounts for each remaining hit, and runs its type checker, since nearly every missed call site is a type error on 1.x.